**Q: I already control which MCP servers load in our local Code sessions. Do I need a separate set of policies for people who use SSH remote sessions in Claude Desktop?**

The Claude Desktop settings you already use carry over. In an SSH remote session, where the Claude Code engine runs on the host, these four settings decide which MCP servers load:

- `isLocalDevMcpEnabled`
- `managedMcpServers`
- `allowedPluginMcpServers`
- `deniedPluginMcpServers`

They apply as they do for a local Code session. What differs in a remote session is where each loaded server runs, on the device or on the host, and that depends on how the server was added.